**Q: Since updating Claude Desktop, our sessions fail behind the corporate proxy with `UNABLE_TO_GET_ISSUER_CERT_LOCALLY`. We renewed our private root CA a while ago. Are the two related?**

**A:** They can be. Claude Desktop v4.16336.0 (2026-11-03), which bundled Claude Code 2.1.317, changed sessions to ignore cross-certificates between old and renewed private root certificate authorities (CAs) in the certificate store. Requests can fail with `UNABLE_TO_GET_ISSUER_CERT_LOCALLY` when the issuing CA of a proxy or gateway names one of those certificates by serial number, in its Authority Key Identifier. Check whether your proxy's issuing CA does that. If it does, add that issuing CA to the certificate store.